**Upgrading `@anthropic-ai/sdk`: should our spread trick change?**

*Our TypeScript tools are wrapped as `{ ...betaZodTool({...}), eager_input_streaming: true }`. We're about to bump the SDK. Is that still the form to write?*

Check which version you land on. The flag makes the Claude API stream a tool's input as it is generated, and its placement changed at 0.136.0. Releases before 0.136.0 need it spread onto the object that the beta helper `betaZodTool` returns, as you have it now. From 0.136.0 onward, pass it as an option of `betaZodTool` itself:

```typescript
import { betaZodTool } from "@anthropic-ai/sdk/helpers/beta/zod";
import { z } from "zod";

const getWeather = betaZodTool({
  name: "get_weather",
  description: "Get current weather for a location",
  inputSchema: z.object({ location: z.string() }),
  run: async ({ location }) => `72°F and sunny in ${location}`,
  eager_input_streaming: true,
});
```